`max_wait_seconds` is an optional property of the wait tool, the tool that Claude calls to pause for a slow result with async tools on the Claude Messages API. It states the longest that one wait can last. The value is an integer number of seconds, from `1` to `86400`. This declaration sets the limit at 600 seconds:

```json
{ "type": "wait_20261101", "name": "wait", "max_wait_seconds": 600 }
```